"How will it know where to look?" asks a developer at a beekeeping cooperative. She has given her hive-inspection agent on Claude Managed Agents a persistent set of notes about each apiary, and she expects to write a lookup endpoint plus a paragraph announcing that the notes exist.

Those notes live in a memory store (public beta), a workspace-level collection of small text documents, and the platform already covers both needs. Once the store is attached through the session's `resources[]`, it shows up inside the container as a mounted filesystem directory. The agent opens an apiary's file, or writes a new one after an inspection, using the ordinary file tools that it uses for any other file. A note in the system prompt tells the agent that the mount is there. To explain what the directory holds, she writes a clear `description` when creating the store, since that text is passed to the agent.